Guy Gur-Ari, Chief Scientist at Augment Code, is quoted in Anthropic's article on the key benefits of agentic coding, the approach in which AI agents execute entire development tasks autonomously. His statement reads: "Tasks that would take weeks for a developer to learn can now be completed in a day or two." Augment Code uses Claude on Google Cloud's Vertex AI, and Anthropic presents the quotation while discussing faster development timelines.